**Recommended length of a tool description**

Anthropic's guide to defining tools recommends at least three or four sentences per tool description. A tool description is the text Claude reads when deciding whether a tool can help with a request. For tools on an MCP server written with the MCP Python SDK, those sentences go in the function's docstring, where they can cover what the tool does, when to use it, and what it can't do.